**Q: I have about thirty skills installed in Claude Code and only touch five of them. Since a skill only loads when it's used, the other twenty-five are free, right?**

Not entirely. The body of a skill, meaning the instructions in its `SKILL.md`, does load only when the skill is used. But Claude Code also gives Claude a skill listing so it knows what is available, and each skill in that listing takes up context on every single turn, whether or not it ever gets invoked. Your twenty-five idle skills are costing you something in each exchange. To see how much, run `/skill-doctor` (Claude Code v2.1.252 or later), which reports each skill's cost and how often it's used.